The **Export** menu in Claude Desktop's configuration window (Developer → Configure Third-Party Inference…) offers the same ADMX template and Profile Manifest as the dedicated template export, but limited to third-party settings, those for devices that use the organization's inference provider. **Developer → Export Configuration Template…** is broader: it can also include **Standard Claude Desktop** settings, for devices that use Anthropic's models through claude.ai.